`claude-lock.json` is the lockfile in which `ant apply` records the IDs of the resources it creates, such as the agent and environment of the webhook demo in anthropics/claude-quickstarts. That repository ignores the file, since every reader creates their own resources. The webhook demo's README gives different advice for other codebases: "In a project of your own, commit it."